Converting a Vi-CELL BLU export named `data.csv` into the Allotrope format ASM takes two imports from the allotropy Python library and one call:

```python
from allotropy.parser_factory import Vendor
from allotropy.to_allotrope import allotrope_from_file

asm = allotrope_from_file("data.csv", Vendor.BECKMAN_VI_CELL_BLU)
```

The second argument is a value of the `Vendor` enum, and the full set of supported vendors can be printed by iterating over it:

```python
for v in Vendor:
    print(f"{v.name}: {v.value}")
```

Both uses appear in the supported-instruments reference of the instrument-data-to-allotrope skill, part of the Bio-Research plugin in Anthropic's knowledge-work-plugins repository.